A Server-Sent Event from the Claude Messages API states its name twice. The `event:` line gives it as plain text, and the `data:` line gives it again as the `type` of a JSON object. In the first event of a stream, `message_start`, that JSON also wraps a `message` object that has `"type":"message"` and an `id` shaped like `msg_...`. The first and last events look like this, with the `message` object abbreviated:

```
event: message_start
data: {"type":"message_start","message":{"id":"msg_...","type":"message",...}}

event: message_stop
data: {"type":"message_stop"}
```